**Watching MCP events arrive as they are pushed**

To receive events continuously instead of polling, the MCP Inspector's experimental `mcpdo` client can hold a push subscription, on a 2026-07-28-or-later connection to a server that advertises the Events extension. Every message becomes one output line: `subscribed`, `active`, `event`, `gap`, `error` or `reconnect`. Ctrl+C stops it. It also stops when the server closes the subscription, in which case a last `terminated` line carries the reason and the process exits, giving scripts an EOF. A saved position can be resumed with `--cursor`. The command is `events/stream <name> [key:=value…]`:

```bash
mcpdo @my-server events/stream incident.created
```